**Running a Claude Tag pilot in one Slack channel**

A pilot confined to one channel needs Claude silent everywhere else, and Claude Tag gets there in three steps under **Claude's access > Channels**:

1. On the **Slack** page's **General** tab, switch off **Respond in all channels**.
2. For each workspace or channel with its own setting, click **Use inherited setting**.
3. Find the pilot channel with the search field, open its page, and switch on **Enable Claude Tag in this channel** on the **General** tab.

This requires the per-scope switches. Shared channels, channels with guests, and one-to-one DMs fall outside them and have to be handled separately.